While debugging, a developer can print the summary Claude wrote for a conversation and see what it captured, since it is ordinary text. Fixing a sentence in it before sending it back is not allowed, though; the object has to return to the Claude API in its original form. The text lives in the `content` field, next to a `signature` field, inside the `compaction` block that on-demand compaction produces. The feature is in beta and uses the header `compact-2026-09-04`.